**Claude Code v2.1.287 and the Bedrock context window default**

Claude Code v2.1.287 marks a change in context defaults on the Amazon Bedrock Invoke API. Before that version, the Fable models and Opus 4.7 and later ran with a 200K window by default there, and they reached the 1M token context window through a `[1m]` suffix on the model ID. From v2.1.287, these models run with the 1M window by default and need no suffix.